The "Critical Include Order" in the Windows build-errors guide of the Zoom plugin for Claude is a four-step sequence of `#include` lines for code that uses the Zoom Windows SDK. The guide calls the order mandatory and says it must be followed in every file. The Windows header comes first, the standard integer types second, other standard headers third and Zoom SDK headers last.

```cpp
// 1. Windows header FIRST
#include <windows.h>

// 2. Standard int types SECOND (for uint32_t)
#include <cstdint>

// 3. Other standard headers
#include <iostream>
#include <vector>

// 4. Zoom SDK headers LAST
#include <zoom_sdk.h>
#include <meeting_service_interface.h>
```